`baseUrl()` on `AnthropicBackend` is the replacement for `getBaseUrl()` in the Claude API Java SDK. The release that uses API version `2026-10-21`, which follows v2, removes `getBaseUrl()` from that class. Since `baseUrl()` returns the same value that `getBaseUrl()` did, the migration for this method is a rename at each call site.

```java
// Before
backend.getBaseUrl();

// After
backend.baseUrl();
```